**Q: I run a team channel in Slack, and nobody there wants Claude's private suggestion cards. Does every person have to mute them one by one?**

No, one channel setting stops them for everyone. Private suggestions are the cards Claude Tag posts in a thread for a single person, labeled "From Claude, only you can see this." Select **Only when @-mentioned** under the channel's **How Claude participates** setting, and Claude sends no suggestions in that channel. The same option makes Claude wait for a person's @-mention before replying, except in threads it's already part of. The individual **Mute for a week** option is different: it affects only the person who selects it and lasts 7 days.